**The Compliance API and Claude's file transfers**

The Compliance API has an activity feed that covers part of file transfers with connectors, the beta feature that lets Claude send files to connected apps and save files from them. On Enterprise plans with the Compliance API enabled, sent files are usually recorded in the feed. Saved files may not be recorded.